**A research preview for all paid Claude users**

All paid Claude users had access from the day of the announcement, and the release carried the label of research preview. Those were the terms under which Anthropic launched plugins in Cowork, its product where the user sets a goal and Claude delivers finished work. A plugin there packages skills, connectors, slash commands, and sub-agents.